# One bucket, two vocabularies: Console labels and Admin API statuses

An administrator looking at **Storage destinations** in the Claude Console and a developer calling the Claude Admin API see the same state under different names. Both are looking at customer-owned storage for Enterprise Frontier Safeguards (EFS, beta). The API object is an External Storage, which is Anthropic's record of your bucket and not the bucket itself.

| The administrator sees | The developer gets | What it describes |
| --- | --- | --- |
| Needs setup | `pending_configuration` | Registration is done and activation is not. |
| Ready | `available` | The bucket is activated and has no workspace on it. |
| Active | `active` | One or more workspaces are set to use it. |
| Draining | `draining` | It was used by a workspace before and is used by none now. |

The Python SDK reads the API value like this:

```python
client = anthropic.Anthropic()

storage = client.beta.organization.external_storage.retrieve(
    "estrg_01SDCCSbTxrXDpWc1phhtcfK"
)

print(f"status: {storage.status.type}")
```

A fifth label, **Failed last check**, is not a `status.type` value. It corresponds to `status.healthy` being `false`, a field that reports the latest check for `available` and `active` records. The opposite value is weak evidence, because `healthy` can remain `true` after the bucket has stopped working.

Two statuses invite wrong conclusions. **Active** may be displayed before any object has arrived, so it doesn't prove that data is stored. **Draining** requires you to keep both the bucket and Anthropic's access to it.

To see every record, call `GET /v1/organizations/external_storage`. The newest records come first, in pages of 20 unless `?limit=` raises the size, up to 1,000. The response's `next_page` value goes into `?page=` on the following call.